Tax expense in a financial model should come out to pre-tax income multiplied by the tax rate, with room for deferred tax adjustments. Revenue should reconcile to its segment or product detail, and the share count should agree with a dilution schedule that reflects options, converts and buybacks. Those three tests make up the income statement portion of the whole-workbook, model-scope audit in the `audit-xls` skill, which Anthropic publishes in the earnings-reviewer plugin of the anthropics/financial-services GitHub repository.